At a freight-tracking company, three engineers share a set of Claude Platform agents. Each of them changes settings by running one-off calls from a laptop, and a wiki page meant to record the current setup is always behind. They want the configuration to sit in their repository, where changes get reviewed and have a history.

The recommended approach is the `ant apply` command of the Anthropic CLI (the `ant` command-line tool). It lets a team keep six kinds of resource as version-controlled files: agents, environments, skills, memory stores, vaults and deployments.

The engineers describe each resource in a file, commit those files beside their application code, and run:

```
ant apply
```

The repository then takes over the wiki page's role as the record of how the agents and their supporting resources are defined.